Being told that a contract "has problems" leaves Tomás, who manages a bicycle repair shop, unsure which sentence is at fault or what to write back to the vendor.

The SaaS example for the contract-review skill in Anthropic's Small Business plugin gives every red or yellow flag three parts. First it quotes the clause verbatim, such as "Vendor may terminate this Agreement immediately upon Customer's material breach." Next it explains the issue in plain terms for the business, under "Problem" for red flags and "Concern" for yellow ones: here, access can be cut off with no chance to fix the breach. Last comes an "Ask for" recommendation, usually with replacement language, in this case "...upon written notice and Customer's failure to cure such breach within fifteen (15) days." A review in that format gives Tomás the clause to find, the reason it matters and wording to propose.